An app with several user-defined tools may want unbuffered input from only some of them. The Claude API handles that choice tool by tool: each definition that should stream its input during generation carries `eager_input_streaming` set to `true`, and the request itself must have streaming turned on. This feature is called fine-grained tool streaming. Its cost is that nothing checks the input before it is sent, which means incomplete or malformed JSON can reach your code.